**Q: My cosign check on the Claude Enterprise MCP tunnel release printed `Verified` twice. Close enough to deploy?**

No. Hold the deployment, and look for the fix in the "Verification fails" troubleshooting guidance. The check (cosign 3 or later, digests from the MCP tunnel releases page) prints one line per artifact that passes: chart, gateway image, client image.

```bash
(
  set -- \
    --certificate-identity-regexp '^https://github\.com/anthropics/(mcp-gateway|tunnel)/\.github/workflows/publish\.yml@refs/heads/main$' \
    --certificate-oidc-issuer https://token.actions.githubusercontent.com
  for REF in \
    us-docker.pkg.dev/anthropic-public-registry/charts/tunnel@<chart-digest> \
    us-docker.pkg.dev/anthropic-public-registry/images/tunnel-gateway@<gateway-digest> \
    us-docker.pkg.dev/anthropic-public-registry/images/tunnel-client@<client-digest>
  do
    cosign verify "$@" "$REF" > /dev/null &&
      cosign verify-attestation --type slsaprovenance1 "$@" "$REF" > /dev/null &&
      echo "Verified $REF" || exit 1
  done
)
```

Only a count of three clears the release. At that point, deploy using those verified digests. If you run a private registry, copy the release into it.